**What an unnecessary row costs, and what a missing row costs**

Adding a Claude tier that did not belong in a cost-search grid has a small price. The staircase walk first probes that tier's cheapest cell, and even a failure is informative, because lower tiers at the same effort are presumed to fail too and the column is pruned. Leaving out a tier that did belong produces no signal at all, as no run ever tests it. A single mechanism can recover from that second mistake, the on-fail extension trigger, which probes the excluded tier's low-effort cell.